To change the model of one running Claude Code background session while leaving your default for new sessions untouched, attach to the session, open the picker with `/model`, and press `s`. That makes a session-only switch, which carries over if the session is respawned. Attaching means entering the session's full conversation from agent view, the research-preview screen opened with `claude agents`. Any other route through the command, an ordinary picker selection or a typed `/model <name>`, changes the session's model and becomes your saved default too.